# Worked example: a source-reading task for grade 8

Suppose a grade 8 history lesson has students read an excerpt and then respond in writing. In the `k12-lesson-plan-creation` skill (anthropics/k12-teacher-skills), Claude would express the task as blocks in `lesson.json`, the file from which the lesson's documents are made.

```json
{
  "type": "group",
  "blocks": [
    {"type": "callout", "kind": "student-task", "label": "Read and respond",
     "text": "What does the author ask for?"},
    {"type": "source_card", "title": "…", "author": "…", "date": "…", "excerpt": "…"},
    {"type": "answer_box"}
  ]
}
```

The prompt is a `callout` whose `kind` is `student-task`, the kind for any work students do, whether an anchor task, an exit ticket prompt or a practice problem shown in the plan. The `special` kind would be wrong, because it is kept for the artifact's one anchoring fact, the target standard, and typically appears once. A `teacher-note` would also be wrong: that kind carries asides that the teacher reads without saying aloud, such as a watch-for, a conferring move or "don't resolve yet".

The excerpt sits in a `source_card`, the block for a primary or secondary source that students read. It holds the title, author and date along with the excerpt text.

No `height_pt` is set on the `answer_box`, so its height follows the grade band. Grade 8 falls in 6-8, which gives about 130pt. The same block would measure about 200pt in K-2, about 150pt in 3-5 and about 115pt in 9-12. Had the response gone into a `fill_table` or onto a `number_line`, that block would already be the writing surface.

Everything is wrapped in a `group`, which holds a task's prompt, stimulus, supports and answer box together so that no page break splits them.